**Should I list every parameter in `required` to be safe? Also, how do I restrict a Claude API tool parameter to a few allowed values?**

Don't list them all. In a tool's `input_schema`, the JSON Schema describing its inputs, `required` is for the parameters that are truly required. Make the others optional with defaults.

For a parameter with a fixed set of values, use `enum`. This schema for a weather tool shows both practices:

```json
{
  "type": "object",
  "properties": {
    "location": {"type": "string", "description": "City and state, e.g., San Francisco, CA"},
    "unit": {"type": "string", "enum": ["celsius", "fahrenheit"], "description": "Temperature unit"}
  },
  "required": ["location"]
}
```

Only `location` is required. The `unit` parameter can be omitted, and its allowed values are `celsius` and `fahrenheit`.